**Same memory, content from one call but not the other**

*Odd one. `retrieve` on a Managed Agents memory gives me the text, but `list` on the same store gives metadata only. Bug?*

That is the intended behavior, because the two calls have different `view` defaults. `memories.list` defaults to `"basic"`, which returns metadata only. `memories.retrieve` defaults to `"full"`, which includes `content`. To get text from a listing in the Python SDK, ask for it:

```python
for m in client.beta.memory_stores.memories.list(
    store.id, path_prefix="/", view="full"
):
    if m.type == "memory":
        print(m.path, m.content)
```

Since `retrieve` already includes the content, the `view` parameter matters mainly on list endpoints. The `type` check skips `memory_prefix` entries, which are directory-like nodes with just a `path`. Memory stores in Claude Managed Agents are in public beta.